**I want to pull a file out of a Claude Managed Agents session that's already running. I just pass the file ID from my upload to a delete call, correct?**

Removal uses the resource ID instead. Each file attached to a session is a resource with its own `id`, in the form `sesrsc_01ABC...`, returned when the file is added or when the session's resources are listed. Send `DELETE /v1/sessions/{session_id}/resources/{resource_id}` with that value. In Python, where `resource` is the object returned when the file was added:

```python
client.beta.sessions.resources.delete(resource.id, session_id=session.id)
```

The resource ID is the positional argument and the session ID goes in `session_id`. From the CLI, the command is `ant beta:sessions:resources delete`. Claude Managed Agents, including this session resources API, is in beta.